**Q: Our quants have built their own scores and their own way of classifying securities. Is there a way to get those into Omega Point so everyone works from the same data?**

Omega Point supports this through content sets, its term for hosted collections of a customer's own signals. Its Claude marketplace listing names three things you can host this way: proprietary quant scores, per-security exposures and custom classifications. The aim, in Omega Point's words, is that "your whole team analyzes from one shared source of truth." Those in-house signals are used alongside Omega Point's partner data ecosystem, so a team can analyze with both its own content and partner data.